**When Claude declines and the record never arrives**

Kwame operates a community noticeboard where Claude turns submitted messages into JSON listings. He is mapping out what his code should do with each outcome, and he isn't sure how to tell that Claude declined a submission or where such a submission should go.

His app uses structured outputs, the Claude API feature that sends a JSON schema in the request's `output_config`. The response's `stop_reason` value tells why Claude stopped. A value of `refusal` means that Claude declined to reply, and the right handling is to have a person take over the request. This differs from `max_tokens`, where the remedy is another attempt with a higher limit. In Python, with `response` returned by the Anthropic SDK's `client.messages.create` and `send_to_moderator` being Kwame's own function:

```python
if response.stop_reason == "refusal":
    send_to_moderator(message)
```